Tool call shape sets the limits of what a harness (the developer code that handles Claude's tool calls) can do in a Claude API agent. A bash call has a single shape, an opaque command string, whether the action is a file search or a `git push`. A call to a dedicated tool, meaning a tool defined for one action, carries typed arguments specific to that action. The harness can intercept, gate, render or audit the second kind.